**Q: When I list projects through the Claude Compliance API, the oldest ones come back first, right? I want to confirm before I write my own sort.**

Yes, that is the order you get. The list call is:

```
GET /v1/compliance/apps/projects
```

It returns project metadata, offers filtering capabilities, and sorts results chronologically, time ascending, by `created_at`, the timestamp of each project's creation. A project created earlier therefore appears ahead of one created later. The sort key is creation time, not `updated_at`, the timestamp of a project's last update. The same path, `/v1/compliance/apps/projects`, is the root under which the Compliance API's other projects endpoints live.